Serving real customers with a Claude chatbot means connecting its tool functions to the business's actual customer database and order management system, in place of hard-coded sample records. Covering tasks beyond customer lookup, order details and cancellation means adding further tools. Both steps are the extensions suggested at the end of "Creating a customer service agent with client-side tools", a Claude Cookbook recipe from April 3, 2024 that uses Python, the `anthropic` SDK and `claude-opus-5-5`. As published, that recipe has no real customer or order information and simulates all of its tool responses.